**Q: My script timed out while adding a network rule to a Claude Tag Bundle. I never retry POSTs for fear of duplicates. How do I find out whether it went through?**

Send the same request again. The Claude API's beta Create Bundle Domain endpoint, `POST /v1/organizations/claude_tag/bundles/{bundle_id}/domains`, can be retried after a timeout or a 5xx error. If the first attempt stored the Bundle Domain (the rule that allows or blocks requests in the Bundle's sessions), the retry returns HTTP 409.

The 409 error code is `domain_already_exists`, found in `error.details.error_code` of the response body. It means that another Bundle Domain of the same Bundle has the same `match` and `action`. On a retry, your script can read that code as a sign that the rule is in place.